When the wrong tool keeps getting called in a Messages API request that offers many Model Context Protocol (MCP) tools, the text describing those tools is a sensible place to look. Through the MCP connector (beta), a supported model such as `claude-opus-5-6` makes its choice from tool names and descriptions. Making each description clear and specific about what the tool does improves how accurately the model selects.